Version history in Claude Data shows a dashboard's earlier versions and lets a user return to one. Open the dashboard and its version history, select a version to preview it, and click "Restore." The preview is read-only and doesn't change the dashboard. After a restore, the dashboard returns to that version for everyone who opens it, and the restore appears as its own entry in version history. People with view-only access can't edit a dashboard or restore a version.